**Q: Claude posted "Session failed to start: the environment's setup script exited with an error." Can I get around it by asking again in a fresh thread?**

A fresh thread in the same scope runs into the same script. In Claude Tag, every session in a scope runs the same setup script at start, and that script belongs to the environment the scope uses. This message means the script exited with an error, so the script itself has to be fixed, in the environment settings. Once it is corrected, mention Claude in the thread to retry. The full message spells out those steps: "Fix the setup script in your environment settings, then mention Claude in this thread to retry."